A logging layer that records the stop reason and the output token count for every streamed Claude API reply can take both values from one event. In the raw Server-Sent Events (SSE) stream, the reason is at `delta.stop_reason` and the count is at `usage.output_tokens`:

```
data: {"type":"message_delta","delta":{"stop_reason":"end_turn"},"usage":{"output_tokens":12}}
```

For this payload the log entry would read `end_turn` and 12 tokens. The event that holds both is `message_delta`, the stream's event for message-level updates.